# Exercise set: will this declaration pass?

Each item describes an MCP tool that a self-hosted sandbox worker is to serve as a custom tool in Claude Managed Agents (beta, header `managed-agents-2026-04-01`). A custom tool is a `"type": "custom"` entry in the agent's `tools` that your code executes. Assume a `claude-opus-5-6` agent and a Python SDK worker.

**Items**

1. The schema is `{"type": "object", "title": "Lookup", "additionalProperties": false, "properties": {"sku": {"type": "string"}}}`.
2. The tool's `description` is `""`.
3. One input property is `ship.to-zip`, and another is `order id`.
4. A Pydantic model produced `{"properties": {"address": {"$ref": "#/$defs/Address"}}}` with a `$defs` block.
5. The schema's top level is an `anyOf` with two object shapes.
6. A ticketing server and a wiki server each expose `search`.

**Answers**

1. It passes. `input_schema` takes the JSON Schema keywords that MCP servers commonly emit, and `title` and `additionalProperties` are two of them.
2. It breaks the rule. `description` is required and cannot be empty, and wrapped MCP tools get no exception.
3. `ship.to-zip` passes and `order id` does not. Property names consist of letters, digits, underscores, dots, and hyphens, 1–64 characters long, which leaves out spaces.
4. It is rejected, since reference keywords such as `$ref` are refused anywhere in the schema. Inline the `Address` schema under `address` before declaring the tool.
5. It is rejected. `oneOf`, `anyOf`, and `allOf` may not appear at the top level.
6. Both cannot keep the name, because a name has to be unique within the agent. Write your own wrapper under a prefixed name, such as `wiki_search`, and make it call the wiki server's original `search`.